The JSON Schema limitations of Claude structured outputs form a single set. It governs JSON outputs, where a schema describes Claude's response, and it equally governs strict tool use, where a tool carries `strict: true`. Both start from standard JSON Schema and lose the same features: `oneOf`, for example, returns a 400 error in either place. Check which model you call, because some rules and limits are different on Claude 5.5 and earlier models.